SSH keys, AWS and Google Cloud credentials, and bash, zsh and PowerShell profile files are examples of the credential and shell-startup locations that Claude could not reach even when a user attached a large location containing them to Cowork. Claude's configuration and session data were blocked the same way. These exclusions came with the 2026-09-04 release of Claude Desktop, v1.46388.3, which let Cowork users attach a whole drive, the home folder, the Library folder on macOS, or Documents and AppData on Windows.